# Questions and Answers: Types and Errors for Claude API Organization Keys

**Which types of API key does the Claude API name?**
Four. The `APIKeyType` definition, which gives the type of an API key, allows `"legacy_admin"`, `"legacy_workspace"`, `"service_account"` and `"user"`.

**How is the creator of an object recorded?**
Through the `APIKeyCreatedBy` object. An actor, in this context, is either a service account or a user: the `type` field takes `"service_account"` or `"user"`. The second field, `id`, is a string containing the ID of the actor that did the creating.

**Can the creator's `type` be `"legacy_admin"`?**
No. That value, like `"legacy_workspace"`, belongs to `APIKeyType` only.

**What does `org_api_key_limit_exceeded` signal?**
It reports that the organization is at its limit of active API keys. The HTTP status is 400, and the accompanying `details` field is an object of type `OrgAPIKeyLimitExceededErrorDetails` that carries `error_code: "org_api_key_limit_exceeded"`.

**Is there an equivalent error for a workspace?**
Yes. When a workspace has reached its limit of active API keys, the code is `workspace_api_key_limit_exceeded`. It also uses HTTP status 400. Its `details` field is a `WorkspaceAPIKeyLimitExceededErrorDetails` object with `error_code: "workspace_api_key_limit_exceeded"`.

**Does the HTTP status distinguish the two limit errors?**
It does not, since 400 applies to both. The `error_code` string shows whether the organization or the workspace hit its limit.